Routes in a Claude Enterprise MCP tunnel, the named internal URLs that the tunnel's proxy reaches, have two permitted kinds of target. The first is an MCP server that requires OAuth. The second is that server's authorization server, when sign-in needs it. An authorization server needs its own route for OAuth sign-in through the tunnel in two cases: it sits inside your network, or its source-IP allowlist blocks Anthropic.